**Q: Someone set workspace-wide instructions in Claude Tag months ago and nobody remembers the wording. Can Python pull them out for me?**

Yes. Use Get Slack Workspace in the Claude Tag API, which is in beta and limited to Claude Enterprise organizations. In the Python SDK, the method is `retrieve` on `slack_workspaces`, and the instructions sit under `settings`:

```python
client = anthropic.Anthropic()

workspace = client.beta.organization.claude_tag.slack_workspaces.retrieve(
    "slws_011CZkZnWa7xPc3uJfZe5LgT"
)

print(workspace.settings.instructions)
```

Replace the example argument with your workspace's `slws_` ID, which is the ID that the Claude Tag API gives the workspace. To get it, call List Slack Workspaces with `slack_workspace_id` set to Slack's own workspace ID, and take the ID from the single item that is returned when the workspace is set up.